December 10, 2026 is the end date of a window in which Claude Enterprise search can have gaps. The window opens at key setup, and it exists for organizations that added their encryption key ahead of that date. Search might not return content added during that period until the content receives its next update. The key in question is the organization's customer-managed encryption key (CMEK).